**Q: I've run plenty of critiques, and "hierarchy" means something different to every reviewer. How does the design-critique skill in Anthropic's Design plugin pin it down?**

It breaks Visual Hierarchy, the third of the five dimensions in its critique framework, into four questions:

- Is there a clear reading order?
- Are the right elements emphasized?
- Is whitespace used effectively?
- Is typography creating the right hierarchy?

In this skill, then, hierarchy covers reading order, emphasis, whitespace and type. The skill's report template has a matching Visual Hierarchy part, which records what draws the eye first and whether that is correct, how the eye moves through the layout, and whether the right things are emphasized.